**The token endpoint `https://auth.claude.com/v1/oauth/token`**

The token endpoint of Sign in with Claude (beta) turns an authorization code into an ID token. Your back end calls it with a JSON POST, so the ID token never goes through the browser. No SDK covers the host, and this Python example uses `httpx`. Here `stored` holds the PKCE code verifier saved when sign-in began, and `client_assertion()` returns a short-lived JWT from your identity provider.

```python
response = httpx.post(
    "https://auth.claude.com/v1/oauth/token",
    json={
        "grant_type": "authorization_code",
        "code": code,
        "code_verifier": stored["code_verifier"],
        "redirect_uri": REDIRECT_URI,
        "client_id": CLIENT_ID,
        "client_assertion_type": "urn:ietf:params:oauth:client-assertion-type:jwt-bearer",
        "client_assertion": client_assertion(),
    },
)
```